**Truth table: when does an `environment_variable` secret reach its host in Claude Managed Agents?**

An `environment_variable` credential in a Managed Agents vault (beta) serves CLIs, SDKs and direct API calls that authenticate through an environment variable. It is keyed by `secret_name`, the variable's name. The sandbox holds only an opaque placeholder, the real value is swapped in at egress, and the agent never sees it.

```python
env_credential = client.beta.vaults.credentials.create(
    vault_id=vault.id,
    display_name="Notion API key for sandbox",
    auth={
        "type": "environment_variable",
        "secret_name": "NOTION_API_KEY",
        "secret_value": "ntn_your-secret-here",
        "networking": {
            "type": "limited",
            "allowed_hosts": ["api.notion.com"],
        },
    },
)
```

In this Python example, `networking` controls which requests use the secret. Whether the agent may reach a domain at all is set separately, at the environment level. A level includes a domain either through `unrestricted` networking or by listing it in `allowed_hosts`.

| Credential includes the domain | Environment includes the domain | Secret-substituted request succeeds |
|---|---|---|
| Yes | Yes | Yes |
| Yes | No | No |
| No | Yes | No |
| No | No | No |

Prefer `"type": "limited"`, which is strongly recommended because it prevents the key from ever being shared with unauthorized hosts. Reserve `"type": "unrestricted"` for callers whose domains can't be enumerated in advance.

Two preconditions sit outside the table. The client has to send the secret value verbatim in an outbound request, so check its eligibility before configuring the credential. Self-hosted sandboxes don't yet support this credential type either. To reproduce the behavior there, operate a proxy of your own that exchanges placeholders for real secrets as traffic leaves.